# Decision guide: stop, defer, undo or shut down?

An application built on the TypeScript Agent SDK often has a "stop" button, but users mean different things by it. The `Query` object returned by `query()` has a separate method for each meaning.

| What the user wants | Method | Condition |
| :- | :- | :- |
| Halt what Claude is doing now | `interrupt()` | Streaming input mode only |
| Let a slow command continue without the turn waiting on it | `backgroundTasks(toolUseId?)` | TypeScript SDK v0.2.139 or later |
| End one background job | `stopTask(taskId)` | Takes the ID of a running background task |
| Put files back as they were | `rewindFiles(userMessageId, options?)` | `enableFileCheckpointing: true` |
| Send no more messages | End the stream given to `streamInput(stream)` | The SDK then closes the session's input |
| Shut everything down | `close()` | Forceful |

**Interrupting.** The result depends on the CLI. One that advertises the `interrupt_receipt_v1` capability in `SDKSystemMessage.capabilities` returns an `SDKControlInterruptResponse` naming the messages that were pending at that moment. CLIs before v2.1.205 give `undefined`, so handle both outcomes.

**Deferring.** `backgroundTasks()` has the effect of Ctrl+B in the interactive terminal. The running Bash commands and subagents that the turn is waiting on move to the background. If one of them later proves unnecessary, `stopTask()` ends it.

**Undoing.** `rewindFiles()` restores files to their state at a chosen user message. Calling it with `{ dryRun: true }` previews the changes, which suits a confirmation dialog.

**Shutting down.** `close()` terminates the underlying process and cleans up all resources, so choose it only when the query is finished for good.